Hana, a librarian, typed "read this PDF" and was puzzled that her document-handling skill was never consulted, even though its description matched the request closely.

The skill-creator skill in Anthropic's claude-plugins-official GitHub repository explains that this can happen. By its account, which speaks of Claude without naming a model version, Claude only consults skills for tasks it can't easily handle on its own. Simple, one-step queries like "read this PDF" may not trigger a skill even if the description matches perfectly, because Claude can handle them directly with basic tools. Complex, multi-step or specialized queries, skill-creator says, reliably trigger skills when the description matches. Hana's short request fell into the first group, so the miss does not by itself show a flaw in her description. A multi-step cataloging request would be a fairer check.